**Q: Is the agent toolset all or nothing? I figured that to keep web search and web fetch away from my agent I'd have to drop the whole toolset. (Go, Claude Managed Agents.)**

Keep the toolset and switch off just those two. Its params include a `Configs` slice of type `[]anthropic.BetaManagedAgentsAgentToolConfigParamsUnion`, which holds settings for individual tools. Add one element for each tool, pick the matching variant, and set `Enabled` to `anthropic.Bool(false)`:

```go
{
    OfAgentToolset20260401: &anthropic.BetaManagedAgentsAgentToolset20260401Params{
        Configs: []anthropic.BetaManagedAgentsAgentToolConfigParamsUnion{
            {OfWebFetch: &anthropic.BetaManagedAgentsWebFetchToolConfigParams{Enabled: anthropic.Bool(false)}},
            {OfWebSearch: &anthropic.BetaManagedAgentsWebSearchToolConfigParams{Enabled: anthropic.Bool(false)}},
        },
    },
},
```

That block is one entry in the `Tools` slice of `anthropic.BetaAgentNewParams`. `OfWebFetch` covers web fetch and `OfWebSearch` covers web search, so you can include either line alone if you only want one of them disabled.